Picking a model for a new Claude Platform project can follow a short sequence. First, ask whether the organization uses zero data retention; if so, the data retention requirements need checking before either model named here is selected. Second, ask whether the job calls for demanding reasoning or long-horizon agentic work, which points to Claude Fable 5.2. Otherwise, most workloads should begin on Claude Opus 5.6. If evaluations on that model keep missing the mark even at higher effort, the next model to use is Claude Fable 5.2.